**Q: My Claude Tag pairing code is brand new, yet the console says "Already connected to a different organization". I thought rejections only meant the code had expired.**

An expired or reused code produces a different error, "Claim code is invalid, expired, or already used". The message you got concerns the Slack workspace itself: it is already paired to another Claude organization, one other than the organization where you're pasting the code from `@Claude connect`. Often that other organization is a trial org. A good first step is to ask whether anyone at your company paired this Slack workspace with a trial Claude organization earlier.